A finance developer, Lucía, has been pasting the billing service's token into prompts so that Claude can look up invoices. She would rather store it once.

A Claude Tag Bundle credential fits: Claude Tag adds the secret to requests that sessions using the Bundle send to the listed hosts, without giving it to the session. She creates a `bearer` credential, which sends fixed headers, through the beta Create Bundle Credential endpoint:

```bash
curl https://api.anthropic.com/v1/organizations/claude_tag/bundles/$BUNDLE_ID/credentials \
    -H 'Content-Type: application/json' \
    -H 'anthropic-version: 2026-10-21' \
    -H 'anthropic-beta: experimental-claude-tag-2026-10-21' \
    -H "Authorization: Bearer $ANTHROPIC_API_KEY" \
    -d '{
          "allowed_hosts": ["api.example.com"],
          "auth": {
            "headers": [{"name": "Authorization", "value": "Bearer YOUR_TOKEN"}],
            "type": "bearer"
          },
          "display_name": "Internal billing API"
        }'
```

The `value` is the whole header, scheme included. The secret is not tried against the service. In an Anthropic-hosted environment, the credential is not added to Claude's fetch tool or to API requests and Git operations on GitHub.